**Third-party plugin names in Claude Code telemetry**

Names of third-party plugins, and of the skills they provide, started appearing in Claude Code's OpenTelemetry output with the December 15, 2026 release, version 2.1.348. The change covered cost data, token data and API request data, and it applied when the user was signed in to Claude. Anyone who prefers that data without the names can set the variable below:

```
OTEL_LOG_TOOL_DETAILS=0
```